**From a failed batch to the offending entry**

A batch submission to the Claude API comes back with a 400 `invalid_request_error` that starts with `requests[7] (custom_id='ticket-208')`. Those two values identify the entry at fault: its index in the batch and its `custom_id`. If the text continues as below, that entry asked for server-side fallback (the beta that retries refusals on another model), and the entire batch was turned away for it.

```text
requests[7] (custom_id='ticket-208'): The `fallbacks` parameter is not supported for batch requests.
```